While testing a signup flow, a freelance developer named Wen has created a trial person in a client's Zoom account and now needs to remove that person from code.

The Zoom plugin's "User and Meeting Creation Chain" guide does this with one HTTP DELETE request to `https://api.zoom.us/v2/users/{userId}?action=delete`. The user's ID goes in the path, `action=delete` goes in the query string, and the OAuth access token goes in an `Authorization: Bearer <accessToken>` header. The guide's helper uses axios:

```javascript
async function deleteUser(userId, accessToken) {
  await axios.delete(
    `https://api.zoom.us/v2/users/${userId}?action=delete`,
    {
      headers: { 'Authorization': `Bearer ${accessToken}` }
    }
  );
}
```

The guide calls this same `deleteUser` function as its rollback step, removing a newly created user when the meeting that should follow could not be created.